**Does `.analytics` mean Enterprise-only usage data?**

*I want usage and cost numbers through the Anthropic SDK. We're on the Claude Console, not Claude Enterprise, so I skipped everything under `client.beta.organization.analytics`. Was that a mistake?*

Partly, because two separate APIs share the `.analytics` accessor. One is the Claude Enterprise Analytics API, which is for Claude Enterprise organizations. The other is the Usage and Cost Analytics API, found at `client.beta.organization.analytics.usage` and `client.beta.organization.analytics.cost`. That second API serves Console organizations and Claude Enterprise organizations alike.

As a Console organization, you can use `.analytics.usage` for usage and `.analytics.cost` for cost. The common prefix doesn't make them part of the Claude Enterprise Analytics API.